**Maintenance routine for an Agent Skill that has grown over many edits**

After months of additions by different people, an Agent Skill can drift away from the standards it met at the start. The routine below brings its main file, `SKILL.md`, back in line.

1. **Measure three things.** The frontmatter `name` has a maximum of 64 characters, and the frontmatter `description` has a maximum of 1,024. The body, meaning the instructions below the frontmatter, is best kept under 500 lines for optimal performance. Descriptions and bodies are the parts that repeated additions lengthen, so count both.

2. **Split an oversized body.** If the count passes 500 lines, move detail into separate files and let `SKILL.md` point to them. This is progressive disclosure: Claude reads a file such as `reference/finance.md` only when a request needs it, and unread files consume no context tokens. Keep the references one level deep, so that a chain of files pointing to further files does not form.

3. **Deal with dated material.** Look for sentences that hold only for a period, such as a note about a transition between two report formats. Delete them, or collect them in an "old patterns" section, which is the only acceptable home for time-sensitive information in a Skill.

4. **Unify the vocabulary.** Several editors often mean several words for one thing. Pick a single term, for instance "customer" over a mix of "customer", "client" and "account", and use it throughout every file.

5. **Replace abstract examples.** "Format the output suitably" shows nothing. A concrete example with actual input and output does.

6. **Restore the steps.** Workflows that have turned into paragraphs through patching should be rewritten as clear steps in order.